`agent/custom_scripts/ui-states/` is the directory for UI state templates in the UI State and Components Specification of the email-agent demo (anthropics/claude-agent-sdk-demos repository). Each template is a TypeScript file defining one kind of persistent application data, and UI state logs go to a dated JSONL file under `.logs/ui-states/`.

```
agent/custom_scripts/
├── ui-states/
│   ├── financial-dashboard.ts
│   ├── package-tracker.ts
│   ├── task-board.ts
│   └── [custom-state].ts
└── .logs/
    └── ui-states/
        └── {date}.jsonl
```